**Workflows in Agent Skills**

A workflow in an Agent Skill is a complex operation written as clear, sequential steps. Agent Skills are directories of instructions and resources, centered on a `SKILL.md` file, that Claude reads when they become relevant. Complex tasks should be broken down this way because clear steps prevent Claude from skipping critical validation. A PDF form filling workflow, for instance, has five steps: analyze the form, create the field mapping, validate the mapping, fill the form, and verify the output.